A 404 keeps crashing the help-desk widget at a regional newspaper. The widget shows support staff what a team may do in Claude, and it fails on only some of the role IDs it looks up. The paper's Claude Enterprise (claude.ai) organization sits beside sister titles under one parent organization.

The lookup itself is right. In the Admin API, a group's `role_ids` field lists the IDs of its attached custom roles. `GET /v1/organizations/rbac_roles/{rbac_role_id}` reads a role, and `GET /v1/organizations/rbac_roles/{rbac_role_id}/permissions` reads what it grants.

The 404 comes from how the data is shared. Groups span the parent organization, but each organization keeps its own role catalog. Fetching a role that belongs to a different organization under the same parent returns 404 for the paper's key. The widget should handle that status by showing the raw ID and continuing.